**When does a pending server tool actually run?**

*Response ended with a `server_tool_use` block and no result. When does it execute?*

At the start of your next request. On the Claude API, a call to a server tool (one Anthropic executes, such as web search or web fetch) can be left pending in two ways. A `pause_turn` response can stop before the call runs, or Claude can call it alongside one of your client tools, giving `stop_reason: "tool_use"`. The timing is identical in both cases. What differs is the request you send: after `pause_turn` you re-send the assistant content as-is, while after `tool_use` you also add a user message with the client `tool_result` blocks. Keep the pending tool defined in `tools` either way.